The `skills/` directory of a Claude Code plugin belongs at the plugin root, the plugin's own top-level folder, and not inside `.claude-plugin/`. Each `skills` entry in the manifest, the `plugin.json` file that names the plugin, has to point at a directory that contains `SKILL.md` rather than at a file. Breaking either rule leaves a plugin that loads without its skills. After correcting the location or the entries, run `/reload-plugins` in the running session to apply the change.